# Choosing how to distribute plugins in Claude Desktop on 3P

The recommended way to distribute an organization's plugins to Claude Desktop on 3P is a plugin marketplace, a catalog file named `marketplace.json` that lists Claude plugins. An administrator hosts the catalog, adds it to the configuration, and Claude Desktop keeps every device in sync in the Claude tab and the Code tab. What the devices can reach and run decides where to host it.

**Choose a git repository when devices can reach a git server.** Each device needs git: Git for Windows on Windows, the Xcode Command Line Tools on macOS, or the `git` package on Linux. From Claude Desktop 20.12914.0 on, that installation can be skipped, with two exceptions. Git is still needed when a marketplace entry sets `credentialKind` to `"userGit"`, and for marketplaces that users add in **Code**.

**Choose HTTPS when devices shouldn't need git.** A web server, an artifact repository or an object store can serve the marketplace as static files, and the fetch follows the same proxy and TLS path as the rest of the app. The plugin archives and `marketplace.json` have to share one HTTPS origin, the only origin that receives the marketplace credential.

An HTTPS catalog can still list a plugin whose `source` is a git repository. Claude Desktop clones that repository without a credential, so the perimeter firewall must allow its host, and versions before 20.12914.0 need Git on the device. Such a plugin installs automatically only when its `source` carries a full commit SHA in `sha`.

**Choose a directory when neither host is reachable.** If devices can't reach a git server or an HTTPS file host, deploy the plugins from a directory instead of a marketplace.